**Two Docker Compose hosts, one Claude Enterprise MCP tunnel, expired server cert. I plan to run the manual renewal on both machines to be thorough. Good idea?**

Run it on the first host only. An added host copies its certificate from the first host and shouldn't renew. In the first host's deployment directory, run:

```bash
docker compose run --rm -T setup renew-cert --output=dir:/data --renew-before=720h
```

Then copy the new certificate to the added host. This command is for installs where the setup component issues the server certificate; if you issue it, renew it yourself instead. Should the last setup run have failed, run setup again before the renewal.